**Threads** and **Tools** are tabs of the Inspector, the side panel in the Console session viewer that Developers and Admins (only) use for Claude Managed Agents. **Threads** reports status, context size and cost per thread, charts context size for the current thread, and lets you switch threads. **Tools** lists every configured tool with its call count, failures and median duration, and from there you can jump to any call.